**Q: What kinds of things can I ask Claude Code to build once I have the Netlify Skills plugin? A few sample requests would help.**

The marketplace listing for Netlify Skills gives example prompts that you can use as models. Four of them ask for a feature to be created or configured:

- "Create a serverless function that handles POST requests at /api/submit"
- "Set up Netlify DB with Drizzle ORM and create a users table"
- "Add an edge function for geolocation-based redirects"
- "Configure image CDN transforms for responsive thumbnails"

Each one matches an area that the plugin's skill references cover: serverless functions, Netlify DB (managed Postgres), edge functions and Image CDN. The skills activate automatically on Netlify projects once the plugin is installed.